**`after_id` when listing organization webhook endpoints**

`after_id` is the parameter that fetches the next page from `GET /v1/organizations/webhooks`, the Admin API list of organization webhook endpoints (Claude API, beta). Use it when a response has `has_more` set to `true`, and give it that response's `last_id`. Pages hold up to 20 endpoints unless you raise `limit`, whose maximum is 100. If the organization has registered nothing, the result is:

```json
{
  "data": [],
  "has_more": false
}
```